**Microsoft Foundry, Google Cloud, AWS: where do streamed thinking summaries work?**

*Q: Our teams are spread across three clouds. If I write one component that streams a summary of Claude's reasoning ahead of the answer, will some of them be left out?*

A: Offerings on all three clouds support it. Streaming thinking summaries, where the request sets the `thinking` field's `display` to `"summarized"`, has stable status on each of these platforms:

- Claude API
- Amazon Bedrock
- Amazon Bedrock (bedrock-runtime)
- Claude Platform on AWS
- Claude Models on Google Cloud (Anthropic managed)
- Claude Models on Google Cloud (Google managed)
- Microsoft Foundry

Both Google Cloud variants are included, and so are both Amazon Bedrock entries. None of the seven carries the feature as a beta.